**Giving Claude a way to run a Skill's code**

Claude builds a spreadsheet with an Agent Skill by running that Skill's code, and the Claude API makes code execution a requirement for Skills. A Messages API request therefore carries two related arguments: `container` says which Skills are usable, and `tools` turns on the code execution tool. These two Python SDK arguments belong in the same call:

```python
container={
    "skills": [{"type": "anthropic", "skill_id": "xlsx", "version": "latest"}]
},
tools=[{"type": "code_execution_20260521", "name": "code_execution"}],
```

The tool is identified by a dated `type`, here `code_execution_20260521`, together with the name `code_execution`.